**Removing a thread doesn't make Claude forget it**

Samir, a site reliability engineer, brought an old troubleshooting chat into the conversation where Claude coordinates his latency work. The chat blamed the cache, a theory he has since ruled out. He removed it, but Claude still mentions the cache theory.

His setup is a Claude Code project, part of Projects in public beta: one project conversation plus threads, the separate sessions that each handle a task. **Move to project** (Pro, Max, Ultra, and Team plans with Projects; not Enterprise) had turned the chat into a thread. Deleting that thread doesn't erase what Claude already read from it, because the project conversation and other threads keep that information.

Samir can say in the project conversation that the cache theory is wrong. Choosing **Delete** in the thread's menu also usually deletes the archived original chat.